A language-learning app uses Claude for two jobs: quick hints when a student is stuck on a word, and detailed feedback on full essays. The developer notices that hints consume more tokens than such a small job deserves, and he has been adding "be brief, don't overthink" to the prompt.

Effort is the Claude Platform feature meant for this decision. It controls how many tokens Claude spends on a response, and it trades thoroughness for token efficiency. Tokens are the units in which Claude's input and output are priced.

Because effort is a trade, the choice follows the job. For word hints, where thoroughness adds little, he can lean toward token efficiency. For essay feedback, where students want careful treatment of their writing, he can lean toward thoroughness and accept that Claude spends more tokens.